`gohighlevel` and `google-analytics-4` are analysis skills in the Windsor.ai for CRM & Pipeline plugin for Claude. The `gohighlevel` skill analyzes GoHighLevel CRM data such as contacts, opportunities, pipeline stages, deal value, appointments and campaigns. The `google-analytics-4` skill analyzes Google Analytics 4 (GA4) website or app data such as sessions, users, new users, engagement and conversions/key events.